**Can someone read a batch without downloading its results on Claude Platform on AWS?**

*Hi all. I'm building a small dashboard that looks up individual message batches by ID. I figured there'd be one IAM action for reading the batch and another for getting the output. Which one is the metadata-only one?*

There isn't a metadata-only action for reading a batch by ID. On Claude Platform on AWS, `aws-external-anthropic:GetBatchInference` authorizes two routes: `GET /v1/messages/batches/{id}`, which returns batch metadata, and `GET /v1/messages/batches/{id}/results`, which downloads the results. Grant it to your dashboard's role and that role can fetch the results too.

The same holds for wildcard grants. The managed policies `AnthropicReadOnlyAccess`, `AnthropicInferenceAccess` and `AnthropicLimitedAccess` contain `Get*` wildcards that include `GetBatchInference`.